Biomni's team compared AI models on identical tasks before building its biomedical agent on Claude. Huang, a member of the team, described the outcome in Anthropic's customer case study: "When we tested identical tasks across different models, Claude showed superior understanding of biological concepts." Huang added, "It clearly has extensive biological knowledge embedded in its training." The case study leaves the Claude version and the other models unnamed.